**Two things about our custom workers for self-hosted Claude Managed Agents: they have the server API key in an env var, and they sandbox with `srt`. What needs rotating, and in what order?**

Both setups exposed keys, and an exposed key stays valid until it is replaced. In each case, close the hole first and rotate second. You can do all of it before you upgrade.

* **Server API key in a worker's environment variable:** Agents can read it. Take it out of the worker, then replace the server API key (the same way as the sample key is replaced) and your environment keys.
* **The `srt` sandboxing script:** Sandbox code could read the environment key. Set up the script and its policy again using the documentation in the new release's archive, then replace the environment key.